Zoom MCP, Zoom Docs MCP and Whiteboard MCP are three separate MCP (Model Context Protocol) servers, each with its own endpoint. The troubleshooting guide in the partner-built Zoom plugin for Claude lists them as follows:

- Zoom MCP: `https://mcp-us.zoom.us/mcp/zoom/streamable`
- Zoom Docs MCP: `https://mcp.zoom.us/mcp/docs/streamable`
- Whiteboard MCP: `https://mcp-us.zoom.us/mcp/whiteboard/streamable`

The Docs endpoint is on the host `mcp.zoom.us`, whereas the other two are on `mcp-us.zoom.us`.